A developer at a franchise company runs one Zoom account with a sub account for each location, and she wants her internal app to change the details of each location's phone numbers, not only look at them.

The Zoom plugin for Claude (`partner-built/zoom-plugin` in the GitHub repository anthropics/knowledge-work-plugins) includes a reference of Zoom's classic OAuth scopes, the named permissions that an app is granted. The entry that fits her goal is `number_management_numbers:write:master`, described as: Manage sub account's phone number detail in "Number Management".

A similarly named scope, `number_management_numbers:write:admin`, has a description that leaves out sub accounts: Manage phone number detail in "Number Management". The `master` version is the one that names them. The reference lists no associated APIs for `number_management_numbers:write:master`, so it tells her what the scope permits but not which calls it unlocks.